# How to recover a Managed Agents async tools client after a disconnect or restart

These steps apply to a Claude Managed Agents session created with async tools enabled, where the agent and its scripts keep working while tool calls wait for your client. The code is Python.

**1. Read the event history, not only the last idle.** A call can wait on you while the status is `running`, so the newest `session.status_idle` might not list it. A stream delivers new events only, so open it and then fetch what came earlier:

```python
with client.beta.sessions.events.stream(session.id) as stream:
    history = [e for e in client.beta.sessions.events.list(session.id) if e.processed_at]
```

**2. Skip handled events.** While the process is alive, an in-memory set of event IDs prevents a second start of the same call.

**3. After a restart, trust your own record.** The in-memory set is gone, and answered calls appear in the history alongside waiting ones. Look each call up before starting it.

**4. Settle every recorded call.** Send the result once you have it. If the work was lost, reply with an error that says the outcome is unknown:

```python
client.beta.sessions.events.send(session.id, events=[{
    "type": "user.custom_tool_result",
    "custom_tool_use_id": call.id,
    "content": [{"type": "text", "text": "The client restarted; the outcome is unknown."}],
    "is_error": True,
}])
```

**What happens during the outage.** A call waiting on you adds no runtime once everything else has finished and the session is idle. If other scripts or server-run calls keep the session `running`, runtime continues to accrue, even when the agent is only waiting. An outcome evaluation is held back too: it waits until no script is open or a stop ends the turn.